Lena markets a university's alumni weekend. She needs a sign-up page with a pick-list for class year, and afterward she wants to send an invitation to the right group of graduates and see how it performed.

Blackthorn Forge MCP, Blackthorn's MCP server for running Salesforce events through Claude, splits this job across two tool groups. The forms tools build registration forms, add questions and create managed dropdowns, so Lena can ask Claude for the form, its questions and the class-year dropdown.

The email and audiences tools take over from there. They browse templates, list segments/audiences, schedule campaigns and pull performance metrics. Lena can look through the templates, ask which segments exist, have the campaign scheduled and later request its metrics. The server is built for teams whose events run on Blackthorn's Salesforce-native package.